**Q: Checking my understanding of Anthropic's TypeScript SDK repo: `src/lib/` and `examples/` are off limits to the code generator, correct?**

Correct. Although most of the Anthropic SDK for TypeScript is generated code, the CONTRIBUTING.md of anthropics/anthropic-sdk-typescript states that the generator will never modify the contents of the `src/lib/` and `examples/` directories. For `examples/`, the guide adds that the files there can be freely edited or added to, so you can change an existing example or write a new one. In generated code, manual edits are kept between generations but may lead to merge conflicts with the generator's changes.